A warehouse operator uses Claude to enter shipments into a slow inventory program. After a click on a menu, the next screenshot often shows the screen before the menu has opened, so the agent works from an outdated picture.

With Claude's computer use tool, the developer's own application executes each mouse and keyboard action that Claude requests. That puts timing in the developer's hands. Some applications need time to respond to an action, so the recommended practice is to add a short delay afterward that lets the user interface update.

In Python, the click handler can pause before it returns:

```python
def click_and_wait(x, y, wait_time=0.5):
    click_at(x, y)
    time.sleep(wait_time)  # Allow UI to update
```

Here `click_at` stands for the application's own click function. The default pause is half a second, and the `wait_time` argument lets the developer choose a different delay for a particular action.